Evidence that a sandboxed agent used a network rule comes from allowed decisions, and only from those that the sandbox's own policy explains. The openshell-policy reference for Claude Managed Agents gathers them by following the stream of each worker sandbox. Denials are not thrown away: they are stored separately and serve as a record. The component doing this on the sandbox host is the audit collector, run as `agentpolicy collect-audit`.